**Q: Rate limits when sweeping lots of tickers in the Research Desk workshop. What do I change?**

Lower `DESK_CONCURRENCY`, which defaults to 4, and sweep fewer tickers live. That is the troubleshooting advice in Anthropic's Research Desk workshop (`research-desk` in `anthropics/cwc-workshops`), a Claude Managed Agents sample whose server starts one filing-analyst session per ticker. The fan-out is bounded: `analyzeMany` in `src/lib/analysis.ts` is a small worker pool over `analyzeTicker`, with a concurrency ceiling that is yours to set. The workshop treats the full watchlist as the take-home version rather than something to run during the live session.